**On-call runbook: customer token events in Linked billing**

Scope: services that hold per-customer OAuth tokens for Linked billing, in the Claude Platform OAuth beta, which can change and might not suit production use. An access token bills one customer, a refresh token renews it, and a connection ties the customer's Claude organization to one of our user profiles.

**A token was exposed, for example in a log.** Anyone who has the access token can bill that customer until it expires. Unlink the customer first, then link them again, in that order. Afterward, verify that tokens and their expiry times live only in a secret store that the refreshing service alone can read.

**A refresh token is gone from the store.** Link the customer again.

**We never received a refresh token.** Check that **Offline access** is on for the app and that the customer approved `billing:attribution offline_access`. If `offline_access` was missing, ask them to approve again. That replaces the connection, so don't unlink.

**A refresh succeeded but we lost the answer.** One repeat of the same refresh token is allowed within 30 seconds of its first use. Past 30 seconds, resending it ends the connection and forces a new link.

**A refresh failed.** Identify the failure before sending the token again. Some retries end the customer's connection, and some failures mean that refreshes must pause for all customers.

**Someone proposes archiving a workspace.** Check whether it is the app's default workspace, because that is where requests with customer access tokens run. Archiving it revokes every token in it.